The board-minutes skill in Anthropic's corporate-legal plugin has a firm rule for a practice profile that records no minutes format. If `~/.claude/plugins/config/claude-for-legal/corporate-legal/CLAUDE.md` lacks one, Claude is told to run cold-start first, and the instruction adds: "Do not proceed with a generic format." Cold-start refers to the plugin's first-run interview, which writes the practice profile:

```
/corporate-legal:cold-start-interview
```